A design studio owns only Macs and Windows PCs, so its administrator, Sofia, is puzzled to find daily connections to Ubuntu servers after rolling out Claude Desktop on third-party (3P).

They come from the virtual machine that runs the shell commands of tasks. While it is running, it checks about once a day for security updates to its own operating system. On x64 devices, it contacts `archive.ubuntu.com` and `security.ubuntu.com`. On Arm devices, including Macs with Apple silicon, it contacts `ports.ubuntu.com`. These checks use HTTPS on port 443; versions before Claude Desktop 19.9903.0 use HTTP on port 80.

With both kinds of device in the studio, Sofia adds all three hosts to the allowlist that she exported from the app's **Egress** section and allows them on the perimeter firewall.